**Saving the finished memo where the client will look**

A consultant's TypeScript Agent SDK agent writes scratch notes and one final memo. He uploads the memo to the team's claude.ai Project by hand and then tells everyone which file matters.

The `Projects` tool can write to the claude.ai Project attached to the session. Its `project_write` method creates or replaces the doc at `path`, so an existing doc there is overwritten. The text comes from exactly one of two fields: `content` carries inline text, and `local_path` names a file inside the working directory. A call supplies one of them, never both. Setting `present_to_user: true` marks the written doc as the deliverable the user needs to see.

```json
{
  "method": "project_write",
  "path": "final-memo.md",
  "local_path": "out/memo.md",
  "present_to_user": true
}
```